Tomasz maintains internal tooling at a logistics firm and has started building on the Claude Agent SDK for Python. He wants to add a command of his own for his team, and before writing one he would like to see a working sample and find out what kind of file holds it.

The `anthropics/claude-agent-sdk-python` repository on GitHub has such a sample. Its examples include a demo plugin with a custom Greet Command, and that command is defined in a Markdown file at this path:

```
examples/plugins/demo-plugin/commands/greet.md
```

The path shows the layout: the plugin is the `demo-plugin` folder under `examples/plugins`, and the command sits in its `commands` folder. Opening the file, Tomasz finds ordinary Markdown, with the heading `# Greet Command` followed by the line "This is a custom greeting command from the demo plugin."